**Detecting a forked skill that was sent to the background**

A forked skill can be dispatched as a detached background agent, and a host built on the Claude Agent SDK for TypeScript may need to recognize that case from the tool's output. Version 0.3.218 made the dispatch visible there. The signal is the value `background: true`, and it appears on `SkillToolOutput`, which started reporting it for detached background dispatches of forked skills in that release.